**Recognizing a computer action in the Claude Messages API**

A call to double-click, hold a key, press a key or drag can be recognized in the Claude Messages API by two fixed values: `type: "tool_use"` (the default) and `toolset_name: "computer"`. The `name` field says which action it is, and `input` carries that action's own parameters. Every such call also has a `caller` and a string `id` restricted to letters, digits, underscores and hyphens by the pattern `^[a-zA-Z0-9_-]+$`. The action names map to these block types:

```
"double_click"     ComputerDoubleClickToolUseBlock
"hold_key"         ComputerHoldKeyToolUseBlock
"key"              ComputerKeyToolUseBlock
"left_click_drag"  ComputerLeftClickDragToolUseBlock
```